Claude Tag, meaning Claude working in a Slack workspace, can look into other public channels while it works on a task, but only by searching. It searches by keyword the same way a person searches Slack, so it can find a message that matches a term. It can't read the full history of a channel unless it has been added to that channel, for example with `/invite @Claude` run in the channel's message box.